**Q: I'm just getting started and trying to picture how a Linux Zoom Meeting SDK project is laid out. What .cpp files go into the demo, and do I need them all?**

The CMakeLists.txt template in the Meeting SDK Linux reference of the partner-built Zoom plugin for Claude (anthropics/knowledge-work-plugins) builds a demo executable named meetingSDKDemo. It starts from a main file, meeting_sdk_demo.cpp, and adds five event listeners, for the auth service, meeting service, meeting reminder, participants control and recording control. Four raw data handler files come last, marked "if needed", so they belong in the build only when your app needs them.

```cmake
add_executable(meetingSDKDemo 
    ${CMAKE_SOURCE_DIR}/meeting_sdk_demo.cpp
    ${CMAKE_SOURCE_DIR}/AuthServiceEventListener.cpp
    ${CMAKE_SOURCE_DIR}/MeetingServiceEventListener.cpp
    ${CMAKE_SOURCE_DIR}/MeetingReminderEventListener.cpp
    ${CMAKE_SOURCE_DIR}/MeetingParticipantsCtrlEventListener.cpp
    ${CMAKE_SOURCE_DIR}/MeetingRecordingCtrlEventListener.cpp
    # Raw data handlers (if needed)
    ${CMAKE_SOURCE_DIR}/ZoomSDKRenderer.cpp
    ${CMAKE_SOURCE_DIR}/ZoomSDKAudioRawData.cpp
    ${CMAKE_SOURCE_DIR}/ZoomSDKVideoSource.cpp
    ${CMAKE_SOURCE_DIR}/ZoomSDKVirtualAudioMicEvent.cpp
)
```